**Worked example: an operations script on the Admin API**

A platform engineer has three chores: confirm which Anthropic organization the script is pointed at, review rate limits for Claude Opus 5.6 (`claude-opus-5-6`), and retire an old API key. All three are Admin API operations, which the Python SDK places under `client.beta.organization`.

```python
org = client.beta.organization.retrieve()
print(org)

for item in client.beta.organization.rate_limits.list(model="claude-opus-5-6"):
    print(item)

for item in client.beta.organization.workspaces.rate_limits.list("wrkspc_..."):
    print(item)

client.beta.organization.api_keys.update(
    "apikey_...", status="inactive", name="retired-batch-key"
)
```

The `retrieve()` call returns the organization's info, which answers the first question.

Next come two rate limit reports. The first is narrowed with `model`. That filter is optional, as is the other available one, `group_type`, so the engineer could drop it altogether. The second report goes through `workspaces.rate_limits` and covers just the workspace whose ID is passed.

The final call does two things at once: `status="inactive"` turns the key off, and `name` relabels it so that colleagues can tell it was retired on purpose.

Suppose a teammate later ports the script to TypeScript. The structure survives, since each Admin API operation has the same shape across SDK languages and differs only in accessor style. TypeScript spells multi-word sub-resources in camelCase, so `rate_limits` becomes `rateLimits` and `api_keys` becomes `apiKeys`.